The `--workdir` flag expects a directory that already exists when the `ant` CLI worker starts. In self-hosted Claude Managed Agents (beta), that directory serves two purposes: the worker downloads skills into it, and tools read and write their files there. Omitting the flag leaves the default value `.`, the current directory. Create the directory first, then start the worker:

```bash
mkdir -p "$HOME/agent-files"
ant beta:worker poll --workdir "$HOME/agent-files"
```